In one week, a senior associate researches a question, pulls together a deal spread over many files and apps, edits drafts in Word, and hears a colleague propose building a custom tool. He wonders which AI product fits which of these jobs.

Anthropic's article "Deploying Claude across the legal industry," published May 15, 2026, matches four Claude products to legal teams' work. Chat is for chat and research, which covers his research question. Claude Cowork is for matter-level work that spans files and apps, like the deal. Claude for Microsoft 365 is for the hours spent in Word, Excel, PowerPoint, and Outlook, where his drafting happens. Claude Platform is for building and deploying custom legal applications, the colleague's idea. Anthropic noted in the same article that most legal teams using Claude were running more than one of these products.